Before rolling Claude Code out to two hundred engineers, Arjun draws a diagram of what happens when Claude tries to run a command. He wants certain commands stopped for everyone without relying on an automated judgment call, and he isn't sure which check comes first.

The permissions system comes first. In Claude Code's auto mode, the classifier, which blocks what it judges irreversible, destructive, or aimed outside the environment, is a second gate that runs after the permissions system. To block Claude's matching calls before the classifier runs, Arjun adds rules to `permissions.deny` in managed settings, the organization-wide scope. Neither the classifier nor user intent can override such a rule.

A `soft_deny` entry in the `autoMode` block is weaker for this purpose, because it works inside the classifier, where a developer-added `allow` entry can override it.